A mobile team wants every unattended Claude Code task in its app repository to pick up the same model variable. So far, each developer has tried to remember to export it by hand.

Project settings handle this. A background session, which is a Claude Code conversation that keeps running without a terminal and appears in agent view (`claude agents`, a research preview), reads its settings from the directory it runs in. The result is the same as starting `claude` in that directory with the configuration flags the session carried over.

The `env` values in project settings are part of what it reads. If the team sets `ANTHROPIC_MODEL` or a provider variable in the project's `env` block, it applies to every background session in that directory. That breadth also means a value left there by a teammate affects all background sessions running in the repository.